# MCP servers and their tools in the Claude Managed Agents API

The beta Claude Managed Agents API describes an agent's MCP (Model Context Protocol) tools at three levels: the server connection, the defaults shared by that server's tools, and the settings of each individual tool.

At the connection level, API responses represent a URL-based MCP server as a `BetaManagedAgentsMCPServerURLDefinition`. The object holds three values: `type`, which is `"url"`, a string `name`, and a string `url`.

The second level is the server-wide default. `BetaManagedAgentsMCPToolsetDefaultConfigParams` configures every tool from one MCP server at once through two optional fields. Its `enabled` field says whether tools are enabled by default, and it defaults to true when it is not specified. Its `permission_policy` field supplies the default permission policy for tools from that server. The resolved counterpart of these defaults is named `BetaManagedAgentsMCPToolsetDefaultConfig`.

The third level is the single tool. `BetaManagedAgentsMCPToolConfig` gives the resolved configuration of one specific MCP tool and has three fields:

- `name`, a string
- `enabled`, a boolean
- `permission_policy`, the permission policy for tool execution

Wherever an MCP `permission_policy` is given, it takes one of three types: `BetaManagedAgentsAlwaysAllowPolicy`, `BetaManagedAgentsAlwaysAskPolicy` or `BetaManagedAgentsAutoPolicy`. The same three types serve both the server-wide default and the resolved configuration of an individual tool. In the default parameters the field may also be null.